**Does anyone have to create a fresh organization for Claude's Enterprise Frontier Safeguards, or can every company use its existing one?**

One combination calls for a new organization. If your company has both a Business Associate Agreement (BAA) with Anthropic and Legacy Zero Data Retention (ZDR), use Enterprise Frontier Safeguards (EFS) in a new organization rather than the current one.

A warning comes with that rule: don't confirm that your current organization is free of protected health information (PHI). That holds for both channels, the Verification Portal and your Anthropic account team. PHI matters here because, on Claude Platform, accepting the EFS terms gives access only to organizations that don't process it. The rule applies when you prepare to offer EFS to your customers, which is in beta.